The create call for a Claude Tag Bundle credential stores the secret and returns the credential, but it never tries that secret against the service. Success therefore says nothing about whether the key is valid. Verification happens in Slack: wait about a minute, then ask Claude to use the service in a channel where the Bundle is attached. The call belongs to the Claude Tag API, a beta open only to Claude Enterprise organizations.